**Finding out which revision went live**

Farah revises her legal-research startup's agent several times a week. She created a recurring job by passing only the agent's ID, and now she wants her internal dashboard to show which revision it runs and whether it has been retired.

The deployment object returned by the Claude API's beta `POST /v1/deployments` answers both questions. A Managed Agents deployment is a configured instance of an agent, and its `agent` field is a reference resolved to a concrete version, with `type: "agent"`, an `id` and a numeric `version`. Passing the ID string in the request pins the latest version, so the response tells Farah which number that was. The `archived_at` field holds the time the deployment was archived and is null when it is not archived.

```json
"agent": {"type": "agent", "id": "AGENT_ID", "version": 7},
"archived_at": null
```